# Briefing: Kepler's Compliance Status and Product Plans (April 2026)

**The company.** Kepler, founded in 2025 by Vinoo Ganesh (CEO) and John McRaven (CTO), makes Kepler Finance, a research platform where financial analysts ask questions in plain English and receive verifiable answers. Claude is the platform's reasoning and interpretation layer. Anthropic profiled the company on April 30, 2026, in its series "How startups build with Claude," and the points below reflect that article.

**What customers demand first.** Financial institutions require compliance infrastructure before they engage. Kepler therefore built three things into the platform from the start:

- full audit logging
- siloed customer environments
- end-to-end provenance, so that a figure can be traced back to the document it came from

**Certifications.** At the article's date, Kepler held SOC 2 Type II certification. Its ISO 27001 certification was underway and had not been reported as complete.

**Why finance came first.** Kepler's platform is domain-agnostic by design, and beginning in finance was a deliberate choice. The team picked finance because it is one of the most demanding environments for AI: the data is dense, the terminology is overloaded (one term can carry more than one meaning), the calculations are complex, and the tolerance for error is zero.

**What comes next.** Ganesh presented the finance platform as a beginning. "Kepler Finance is our first product," he said. "It won't be the last."